**Q: My Zoom Meeting SDK Linux bot acts differently depending on which SDK version it runs against, and I can't tell why. What should I do with errors and logs?**

Two points on the resilient bot checklist in the partner-built Zoom plugin's Meeting SDK Linux guide (anthropics/knowledge-work-plugins) apply. First, parse the SDK's error codes so that the bot can adapt its behavior. Second, log everything, which is how you debug version-specific issues.

The guide's resolution fallback over 1080P, 720P and 360P does both, reading the `SDKError` result and printing the choice:

```cpp
for (auto res : resolutions) {
    SDKError err = video_renderer->setRawDataResolution(res);
    if (err == SDKERR_SUCCESS) {
        std::cout << "Using resolution: " << res << std::endl;
        break;
    }
}
```